**Q: What's the simplest way to think about Claude Skills? I keep overcomplicating it when I explain it to my team.**

Anthropic offers a one-line mental model in "Improving frontend design through Skills" (November 12, 2025): "skills are prompts and contextual resources that activate on demand, providing specialized guidance for specific task types without incurring permanent context overhead." Put plainly, a skill supplies guidance for one kind of task and enters the context only when that kind of task comes up. Anthropic says this makes effective prompts reusable and contextual, and that developers can benefit from Claude's steerability without stuffing instructions for many unrelated tasks into the system prompt.